Jonas, a researcher on a Pro plan, opens a session on his lab computer from his phone, and the Claude app asks for Face ID. He is curious where the face scan goes.

It stays on the phone. The prompt comes from Trusted Devices, the setting that requires a verified device for Claude Code Remote Control sessions. Biometric checks run on the device through the operating system or browser, the same mechanism as passkey sign-in. Anthropic never receives or stores fingerprints, face data, or any other biometric information. Only the device's public key and basic metadata, such as display name, platform, and enrollment time, are stored.

Jonas can see enrolled devices under **Trusted devices** at claude.ai/settings/account. The setting is off by default and available on Pro, Max, Ultra, Team, and Enterprise plans.